Malicious payloads can be hidden inside the input that a user sends to an AI agent, and the agent has no reliable way to tell them apart from legitimate instructions. A filter outside the agent is therefore needed, one that turns away suspicious content before any processing takes place. That claim, and the recommendation to use input validation as the external filter, come from Anthropic's guide "Zero Trust for AI agents".